A private equity associate inherits a workbook in which the optimistic and pessimistic assumptions are mixed into one list, with no sign of which year each figure applies to. She wants a layout that separates the cases.

The dcf-model skill in Anthropic's financial-services repository tells Claude to build a separate assumption block for each of the Bear, Base and Bull scenarios in a discounted cash flow (DCF) model. Each block is laid out horizontally across the projection years and must include a section header, a column header row showing those years (FY1, FY2, etc.) and data rows.

Eight assumptions appear in each block: Revenue Growth %, EBIT Margin %, Tax Rate %, D&A % of Revenue, CapEx % of Revenue, NWC Change % of ΔRevenue, Terminal Growth Rate and WACC. D&A is depreciation and amortization, NWC is net working capital, and WACC is weighted average cost of capital.